**A channel's configuration can be stitched from three levels at once**

One Slack channel might get its on/off state from its own stored value, its model from the workspace, and its guest policy from the organization's Slack defaults. That mix even holds when the workspace has Claude turned off: the channel's `true` overrides it without affecting the inherited model. The reason is per-setting inheritance in the Claude Tag API, an Enterprise-only beta, where `enabled`, `model`, `environment_id` and `guest_policy` independently take the nearest level's value.